The sole staff attorney at a retail chain with stores in several states gets a steady stream of requests from HR: look over this dismissal, decide whether this worker is a contractor, update the handbook. The answer often depends on which state the employee works in.

The Employment Legal plugin for Claude addresses that dependence directly, since Anthropic describes it as jurisdiction-aware. It reviews hires and terminations, classifies workers, tracks leave deadlines, runs investigations, and drafts policies with state supplements. For the handbook request, that means a policy drafted along with additions for individual states. A plugin is an installable package of skills, subagents, and connectors for one practice area, and this one can run in Claude Cowork or the Microsoft 365 add-ins. The attorney stays in the workflow, reviewing and approving each output before it moves downstream.